Dealers pay a used-car auction site a small fixed fee per valuation, so the site knows roughly what each one may cost to produce. Its agent looks up comparable sales, checks listings and makes several decisions before it replies and waits for the dealer.

That workflow matches what task budgets are designed for. A task budget is an advisory token allowance for a full agentic loop. It works best when Claude makes multiple tool calls and decisions before finalizing its output to await the next human response. It suits long-horizon tasks where Claude should regulate its own token spend, or where there is a predictable per-task cost or latency ceiling.

To use it with `claude-sonnet-5-6`, add `"task_budget": {"type": "tokens", "total": 64000}` to `output_config`, adjusting `total` to the job. The feature is in beta and requires the header `task-budgets-2026-03-13`.